# How Console Hooks and Status Lines Layer with Other Claude Code Settings

An organization that manages Claude Code in the terminal from the Enterprise Admin Console can set `hooks` and `statusLine` in the JSON on the **Claude Code** page. Both settings run commands on the developer's computer, and both require Claude Code 2.1.336 or later. They can meet three other sources of settings: the computer's own Claude Code managed settings, the developer's personal settings, and a group's permission policy in the console.

Hooks accumulate. In the terminal and in VS Code, the hooks in a computer's managed settings run together with the console's hooks. The developer's hooks run as well, unless the admin sets `allowManagedHooksOnly`. A developer who sets `disableAllHooks` in personal settings doesn't stop the console's hooks. Hooks written in a group's policy are added to the organization-wide hooks.

The status line works by replacement. A console status line shows in place of the computer's status line and in place of the developer's. When the console sets none, the computer's status line shows, with one version exception: before Claude Code 2.1.337, the computer's status line doesn't show even when the console sets none. The VS Code panel has no status line.

`disableAllHooks` has a wider effect in a group's policy than in a developer's settings. Set to `true` in a policy, it turns off the console's hooks and status line for that group, and also the hooks and status lines that the group's developers configured themselves. The hooks and status line from the computer's managed settings still run.